Among the things that can be lost when a self-hosted Claude Managed Agents database is replaced with a backup are grant credentials. The risk applies to deployments that use workload authorization grants. If yours is one of them, check ahead of the restore how grants behave in a rollback; the guidance to read is the rollback rules for grants.